`logging.errors` is a boolean setting of the self-hosted Claude Managed Agents server, with the environment variable `CMA_LOGGING__ERRORS` and a default of `false`. When it is `true`, the server's log includes the error messages of `4xx` and `5xx` responses. One of those messages can quote a value that the client sent, so enabling the setting can put client data in the log.

```yaml
logging:
  errors: true
```